**Q: We already have a component library. Will the Figma MCP server make the agent aware of it, or will it rebuild everything from scratch?**

The Figma MCP server, the Figma connector in the Claude marketplace, has a feature aimed at this, called "Code smarter with Code Connect." Code Connect is where the server gets its information about components that already exist. It derives that knowledge from Code Connect information and passes it on to AI agents, so they know which components your team has. According to the connector's listing, reusing your actual components in this way boosts the quality of the output. One of the connector's tools is named get_code_connect_map.